The `instructions` setting in Claude Tag holds instructions for Claude and is reported as a String in each workspace's `settings` by the Anthropic Terraform provider's `anthropic_beta_claude_tag_slack_workspaces` data source. Unlike `model` or `enabled`, where the nearest settings level decides, instructions add up. The text from every settings level that sets it is joined together, with the broadest level placed first.